**Rewinding checkpointed files with the `claude` executable**

The `claude` executable, which you get by installing Claude Code, can rewind files that were checkpointed in a Claude Agent SDK session. It is an alternative to calling `rewindFiles()` in TypeScript or `rewind_files()` in Python. Two values must have been captured from the session: the session ID and the checkpoint UUID, which is the UUID of the user message for a prompt that started a turn. Rewinding restores files on disk and leaves the conversation history unchanged.

```bash
CLAUDE_CODE_ENABLE_SDK_FILE_CHECKPOINTING=true claude -p --resume <session-id> --rewind-files <checkpoint-uuid>
```